# Q&A for teams running retired Claude models with tools on Bedrock or Google Cloud

The Claude API adds a special system prompt to requests that use `tools`, and its token count is part of the cost. Several models with published counts are retired apart from specific cloud platforms.

**Where is each retired model still offered?**

- Claude Sonnet 4.5: retired, with Amazon Bedrock (bedrock-runtime) as the exception.
- Claude Opus 4.1: retired, with two exceptions, Bedrock and Claude Models on Google Cloud (Google managed).
- Claude Opus 4 and Claude Sonnet 4: retired, except on Claude Models on Google Cloud (Google managed).

**We use Claude Sonnet 4.5 on bedrock-runtime. Which number belongs in our estimate?**

Use 496 tokens when `tool_choice` is `auto` or `none`, and 588 when it is `any` or `tool`. Both assume that at least one tool is provided.

**Do Claude Opus 4, Claude Opus 4.1 and Claude Sonnet 4 need separate entries?**

No. The three models have identical figures: 313 tokens for `auto` or `none`, and 315 for `any` or `tool`.

**Why are there two numbers for four `tool_choice` values?**

The values come in pairs. `auto` and `none` carry the same count, and so do `any` and `tool`. The second pair costs more on every model that lists both counts.

**Is the difference between the pairs a constant?**

It varies by model. On Claude Opus 4, Claude Opus 4.1 and Claude Sonnet 4 it is 2 tokens. On Claude Sonnet 4.5 it is 92. On Claude Opus 5 the counts are 286 and 406, a difference of 120. A spreadsheet built around the 2-token gap will understate `any` and `tool` requests on those other models.